**Q: I want trial search from ClinicalTrials.gov inside Claude Code, but I don't see it listed. What am I missing?**

The ClinicalTrials.gov connector has to be connected in Claude first. For an individual user, that means Settings > Connectors, finding "ClinicalTrials.gov" and clicking "Connect".

Next, sign in to Claude Code with the same Claude account, and then restart Claude Code. To switch accounts, run:

```
/login
```

After the restart, check the list of connectors:

```
/mcp
```

ClinicalTrials.gov should appear in the claude.ai section of that list. If it isn't shown, select Show unused connectors at the end of that section.